**What does deploying `kubernetes/chart` do in a restore?**

*Reviewing a restore plan for self-hosted Claude Managed Agents on Kubernetes. It deploys `kubernetes/chart` just once for our staging and production environments. What are the effects, and is once enough?*

Once isn't enough. `kubernetes/chart` is the sandbox chart, and it's deployed separately for every environment, from the old archive's top directory:

```bash
helm upgrade cma kubernetes/chart --namespace cma -f cma-values.yaml --wait
```

For each run, put in that environment's own Helm release name, namespace, and sandbox values file.

Expect two effects. The deployment restarts the dispatcher, and it permanently removes the `/workspace` files of sessions created since the backup, even with idle cleanup off. Your plan should copy any needed files before this step.